AI Fluency for Scientists, a beta course on Claude Academy, states three abilities that learners will have by the end. They will be able to get help analyzing sensitive data without sharing the data itself. They will know how to ask for answers they can check, with the code, assumptions and sources shown. They will also be able to hand off a whole workflow and test whether the result can be trusted.